# Decision Guide: Reviewing a Draft PRD from write-spec

After the write-spec skill (product-management plugin, Anthropic's anthropics/knowledge-work-plugins repository) generates a product requirements document (PRD), it tells Claude to ask if any sections need adjusting and to offer to expand specific ones. The checks below apply the skill's own guidance to that review.

**If a user story begins with a bare "user",** ask for a more specific type, such as "enterprise admin". Every story should fit the pattern "As a [user type], I want [capability] so that [benefit]".

**If a story describes how something works,** have it rewritten around what the person wants to accomplish, with a benefit that explains the value delivered.

**If only the smooth path or one persona is covered,** request edge cases (error states, empty states, boundary conditions) and, where the feature serves several personas, stories for each user type. Stories should be grouped by persona and ordered by priority.

**If the scope looks open-ended,** check Non-Goals. It should list 3-5 things this version explicitly will not do, each briefly justified, for example as having too little impact, being too complex, belonging to a separate initiative or being premature. The skill gives two purposes for this list: preventing scope creep during implementation and setting stakeholder expectations.

**If an unresolved issue has no owner,** it belongs in Open Questions with a tag for who must answer it, whether engineering, design, legal or data.

**If scheduling is unclear,** look at Timeline Considerations, which should cover hard deadlines, dependencies and phasing.

**If the draft is settled,** consider the follow-up artifacts Claude is told to offer: a design brief, an engineering ticket breakdown or a stakeholder pitch.